**I've renamed a reference doc in the Zoom plugin. The content didn't change, so there's nothing else to do before the pull request, correct?**

No, there is a further check. The quality standards in the contributing guide for the partner-built Zoom plugin in anthropics/knowledge-work-plugins ask contributors to check that moved or renamed docs still have inbound links, meaning links from other files that point to them. The guide's maintenance checklist makes a related request: after moving or renaming docs, update cross-links from the relevant parent `SKILL.md` files, which are the entrypoints of the skill directories. The quality standards also ask you to remove outdated guidance that no longer matches the current plugin structure, so look for text that still describes the old arrangement.